**An awards bot with no winners**

An event ticketing company's bot hands out monthly badges for most commits, most pull requests, and most skill runs in Claude Code and Cowork. The commit leaderboard is all zeros. The organization uses customer-managed encryption keys, under which Anthropic leaves some details of Claude Code and Cowork use out of analytics.

In Claude Enterprise Analytics API user activity, `claude_code_metrics.core_metrics` is affected this way:

- `commit_count` and `lines_of_code` (lines added and removed) can be zero.
- `pull_request_count` can be lower than the real number.

The skill badge is skewed as well. A skill that a user starts in Claude Code or Cowork by typing a slash command, such as `/skill-name`, is not counted in skill usage or in Cowork skill counts in user activity. Skills that Claude invokes without a slash command are still counted. None of these badges should rest on those numbers.